**Which rules govern a skill's inline shell commands**

Default-mode permission rules, rather than the classifier, decide the shell commands that a Claude Code skill or slash command includes inline with `!`. Some commands match no deciding rule, and each of those is run as a reviewed tool call. This behavior dates from Claude Code 2.1.271, which made it a change to auto mode.